**Structured outputs in the Python Claude Agent SDK**

Structured outputs is a feature of the Python Claude Agent SDK that lets an agent return validated JSON matching a schema that the developer provides. Version 0.1.7 added support for it. The same version also brought automatic fallback model handling and support for a locally installed Claude CLI.